**`tasks/get` and `tasks/update` replace `tasks/result`**

`tasks/get` and the new `tasks/update` method hold the whole polling lifecycle of the Model Context Protocol Tasks extension as designed in SEP-2663 (created 2026-04-27). Consolidating the lifecycle into these two methods lets the proposal remove `tasks/result`, the method from the experimental `2025-11-25` tasks that blocked until an operation completed. SEP-2663 has Final status and is preserved as a historical record, so the current MCP specification is the authority on present behavior.